**A few of my variants failed to rebuild at the thin end of the range. Is the skill broken, and did I lose the batch?**

Neither. The design-space-explore skill in Claude for Manufacturing treats a failed regeneration as expected, not as a bug. Regeneration is the rebuild of the CAD geometry after a parameter changes, and at the extremes of a range it routinely goes wrong: geometry self-intersects, or a feature fails to rebuild. Such a failure does not abort the batch. It is reported for that variant along with what failed, and the failed variant stays in the manifest handed to the `trade-study-report` skill rather than being dropped.